The citations toggle is one of three request switches that share an invalidation pattern in Claude prompt caching, which stores prompt prefixes in the order `tools`, `system`, `messages`. Enabling or disabling citations modifies the system prompt, so the system and messages caches are invalidated while the tools cache remains valid. Turning web search on or off does the same thing for the same reason. The third switch is speed: moving between `speed: "fast"` and standard speed also invalidates the system and messages caches and spares the cached tools.